Priya runs clinical operations at a mid-sized biotech that uses Medidata, a provider of clinical trial solutions to the life sciences industry. Her team spends its days in two places: Medidata's platform for trial work, and Claude for drafting and analysis. People copy information from one window to the other by hand, both when they have questions about the platform and when they are deciding where to run a study.

The Medidata connector in Claude fits this situation. It lets Medidata customers connect Claude to their Medidata platform data, with two aims: streamlining platform support and optimizing site selection for clinical trials. The integration relies on Claude's ability to use remote connectors. A member of Priya's team opens Settings > Connectors in Claude, finds "Medidata", clicks "Connect", and follows the authentication instructions.